# Old name, new name: a lookup table for Anthropic Ruby SDK 1.67.0

Version 1.67.0 (2026-08-27) of anthropic-sdk-ruby renamed classes, attributes and arguments in the beta Skills and Files resources, `client.beta.skills` and `client.beta.files`.

| Before 1.67.0 | From 1.67.0 |
|---|---|
| `Anthropic::Beta::BetaSkill` (container skill reference in beta Messages) | `Anthropic::Beta::BetaContainerSkill` |
| `SkillCreateResponse`, `SkillRetrieveResponse`, `SkillListResponse` | `Anthropic::Beta::BetaSkill` |
| `Version*Response` | `Anthropic::Beta::Skills::BetaSkillVersion`, `BetaDeletedSkillVersion` |
| `display_title` | `display_name` |
| `latest_version` | `latest_version_id` |
| `Anthropic::Internal::Page` | `Anthropic::Internal::PageCursor` |
| `before_id:` / `after_id:` | `page:` / `ids:` |

The first two rows need care because `BetaSkill` appears on both sides. Code that builds a reference from `skill_id`, `type` and `version` for a beta Messages container needs `BetaContainerSkill`. Code that reads what `client.beta.skills.create`, `retrieve` or `list` returns is working with the new `BetaSkill`. A search for missing constants will not find the first case, since the constant still exists.

Two different attributes are called `version`. The container reference has one among its three fields. The skill version object lost its Unix-timestamp `version`, and a `BetaSkillVersion` is now identified by an `id` of the form `skver_…`.

The `display_name` change applies both when reading a `BetaSkill` and when passing the keyword to `client.beta.skills.create`.

The last two rows concern `client.beta.files.list`. Its cursor page exposes `data` and `next_page_`, whereas the earlier page exposed `data`, `has_more`, `first_id` and `last_id`. Loops built on `auto_paging_each` need no edit.